Ten days after a brewery group began moving personal Claude accounts into its Enterprise workspace, admin Lukas verified the email domain of a newly acquired cider maker. Nobody at the cider maker has received a notice, and he suspects a fault.

This is how domain claiming on Claude Enterprise plans works. Each claim covers only the domains verified at the moment it was initiated. Accounts on a domain verified later aren't notified or migrated as part of the running claim, and only one claim can be in progress at a time.

To migrate a later domain, Lukas should:

1. Wait for the current claim's 30-day window to end.
2. Verify the new domain, if that isn't done already.
3. Review the accounts on the new domain, then initiate a new claim.

The new claim has its own 30-day window, and those accounts receive the same email and in-product notifications.